**Time-based code execution billing: two rules to plan for**

Time-based billing applies to the Claude API code execution tool when a request includes neither `web_search_20260209` nor `web_fetch_20260209` (or later versions). Two rules make the billed time larger than one might guess. First, execution time has a minimum of 5 minutes. Second, a request that includes files is billed for execution time even if the tool is never called, because the files are preloaded onto the sandbox container.